Following a bug through a project, or figuring out what a particular feature does, requires reading the code and making sense of it. A developer facing either job can hand it to Claude Code, the agentic coding tool from Anthropic. Codebase comprehension is one of its core abilities: ask for an explanation of a feature or for the path of a bug, and it reads the code to answer.